A team tuning a Claude-powered travel itinerary planner sees an odd chart. The cases they study climb nicely every round, while the cases they hold back stay flat. They had built the study set from the lowest scorers in the first run.

The `/claude-api hillclimb` workflow in Claude's `claude-api` skill identifies this pattern, a healthy train gain with a flat test set, as the signature of selecting train by low baseline score. Train is the set whose transcripts the analyzer reads to propose changes, and test is scored but never read. Two things go wrong. The analyzer sees only pathological cases and tunes for the tail. Those cases also regress toward the mean when re-run anyway, so they rise with no real improvement. The correct split is random, stratified by `tags[0]`, with train large enough to contain failures naturally.